An associate at a healthcare investment fund is assessing a small drug company. She needs to know what regulators have approved, how rival labels differ and whether existing patents stand in the way, and she assumes that biomedical data tools are built only for bench scientists. The Amass Connector in the Claude marketplace lists business and regulatory work as well. Its listing names regulatory intelligence (FDA and EMA), drug approval and label comparison, patent landscape and freedom-to-operate research, and due diligence and competitive intelligence as workflows it can power. It also names AI agents that require grounded biomedical evidence, which concerns her engineering colleague, who is building an agent. The connector holds regulatory approvals, drugs and patents among its cross-linked record types.